A Legacy ZDR workspace, meaning a Claude Platform workspace on legacy zero data retention, is one where Anthropic doesn't store your prompts or responses. Since a customer-managed encryption key (CMEK) encrypts stored data, such a workspace can't have one attached. The workspaces that do accept a key are those with Standard data retention (30 days) and those using Enterprise Frontier Safeguards (EFS), which is in beta.